A team can iterate on a Claude API prompt or configuration for several rounds, watch the eval score rise, and finish with no real gain to ship. This happens when the evaluation suite guiding the iterations is broken, so that the quantity going up is an artifact of the eval. Repeated optimization compounds the original error instead of correcting it. That score-guided loop is called a hillclimb, and the risk is the reason to audit the eval before climbing on it.